**Q: What request removes a Zoom user over the REST API?**

The Zoom plugin's "User and Meeting Creation Chain" guide, part of the anthropics/knowledge-work-plugins GitHub repository, sends an HTTP DELETE to `https://api.zoom.us/v2/users/{userId}?action=delete`. The request carries the OAuth access token in an `Authorization: Bearer <accessToken>` header. Its helper, written with axios, takes the user ID and the token:

```javascript
async function deleteUser(userId, accessToken) {
  await axios.delete(
    `https://api.zoom.us/v2/users/${userId}?action=delete`,
    {
      headers: { 'Authorization': `Bearer ${accessToken}` }
    }
  );
}
```

The guide uses this helper as a rollback step, removing a newly created user when creating that user's meeting fails.